**Decision Guide: Setting Up Claude for Microsoft 365 for a Team**

Claude for Microsoft 365 is Anthropic's product that brings Claude into Excel, PowerPoint, Word, and Outlook. The situations below match common setup questions to what the product provides.

**If the team will use Claude accounts:** members can sign in with a Claude account.

**If the organization prefers its current cloud provider:** it can connect with credentials from Microsoft Foundry, Amazon Bedrock, or Gemini Enterprise Agent Platform. Claude for Microsoft 365 is available on all three. Anthropic says the product works within an organization's existing compliance framework.

**If the team has established templates:** Claude uses them. It inherits heading styles, slide masters, formula conventions, and numbering from the user's files, and changing one section leaves the others undisturbed.

**If people want to check Claude's work first:** Anthropic says every edit can be reviewed. Word shows tracked changes, Excel shows highlighted cells, and Outlook holds drafts until the user acts. By Anthropic's account, nothing is sent or saved until the user says so.

**If the team repeats the same process:** once the process is right, it can be saved as a skill, meaning a saved workflow. Team members then use that skill the same way in Word, Outlook, PowerPoint, and Excel.